A general counsel has thirty minutes to review how his team's assistant was configured last quarter. He cannot reread everything and asks which settings are most likely to need changing.

The cold-start-interview skill in the corporate-legal plugin, from Anthropic's claude-for-legal repository, names three parts of the practice profile (the plugin's saved config) as the ones most often adjusted after first setup. They are the M&A materiality thresholds, the disclosure schedule format and issues memo template, and the entity tracker cadence. The thresholds matter because they decide which contracts get full review and which get triaged.

He can start with those three. A quick change is a direct edit to `~/.claude/plugins/config/claude-for-legal/corporate-legal/CLAUDE.md`, which is plain text. To refresh a whole module, he runs one of these:

```
/corporate-legal:cold-start-interview --module m&a
/corporate-legal:cold-start-interview --module entities
```